A newly hired grants officer signs in without trouble, but Claude Desktop gives him no models to choose from. He assumes the installation is broken and files a ticket.

In Claude for Government, this is what happens when a member's seat tier is Unassigned. The seat tier decides which models a member can use and how much. An Unassigned member can sign in, but Claude Desktop offers no models.

An organization owner fixes it in the web portal's admin view: open **Users**, find the member, and choose a tier from the **Seat tier** dropdown. The change applies at once, and the models appear the next time the member starts Claude Desktop. Where directory groups set tiers through directory sync (SCIM), the lasting change is to the group in the identity provider.